**Q: Our MCP client connects to the same servers over and over. Can the discovery result be cached, or is that off limits?**

It can be cached. In the Model Context Protocol (MCP) specification version 2026-07-28, `server/discover`, the method that returns a server's supported versions, capabilities and identity, supports caching. The specification's example result ends with two fields, `ttlMs` and `cacheScope`, which sit directly inside `result` next to `supportedVersions` and `capabilities`. Here is an excerpt with the other fields left out:

```json
{
  "result": {
    "supportedVersions": ["2026-07-28"],
    "ttlMs": 3600000,
    "cacheScope": "public"
  }
}
```

The values `3600000` and `"public"` are the ones used in that example, so read the values from each server's own response.